**`profile_grant_blocked_by_session` during srt's automatic refresh**

On Windows (alpha), Anthropic Sandbox Runtime's `initialize()` rejects with `profile_grant_blocked_by_session` when it must re-run the user-profile read grant while another sandbox session or command is running, because the refresh needs none to be active. More generally, a refresh that does not finish, whether it fails, times out or is blocked in this way, makes `initialize()` reject with a typed error. During the refresh, a recorded object that no longer exists is simply dropped, and one that has moved has its entry taken off where it now is.